The facebook-post-format-performance-review skill is included in Facebook Posts Skills - Automations.app, a Claude marketplace plugin with 12 Agent Skills. Its listed function is to compare organic Facebook Page post formats and themes fairly. For that comparison it uses matched observation age and explicitly scoped outcomes. The listing adds that the skill is for organic Page posts only, not Ads, Reels or publishing.